**Q: I recall Anthropic's `/kb-article` skill capping paragraphs at about four sentences. Do I have that right?**

You do. The formatting rules of `/kb-article`, the knowledge base drafting skill in the customer-support plugin of anthropics/knowledge-work-plugins, say to keep paragraphs short, at "2-4 sentences max." A companion rule applies to sections: each one should hold a single idea, and a section that covers two topics should be split. Both rules fit the skill's drafting step, which asks Claude to keep the article scannable through headers, numbered steps, and short paragraphs.